An internal auditor asks what outside rulebooks a claims screen was checked against and whether a colleague could rebuild the same set later. In the fraud-detection skill of Anthropic's Claude for Healthcare plugin, the script `fetch-reference.js` pulls the reference data into a versioned database, `reference.duckdb`. The skill's README describes it as "All public, all reproducible."

The download covers National Correct Coding Initiative (NCCI) data, Physician Fee Schedule relative value units (PFS RVU), the List of Excluded Individuals/Entities (LEIE), revoked and opt-out lists, Medicare Coverage Database (MCD) coverage, Part B, Part D and durable medical equipment (DME) benchmarks, ownership data and 51-state Medicaid policy text.

```bash
node scripts/fetch-reference.js 2026q3
```

The auditor can read more in the skill's REFERENCE-DATA.md file.